**How to upload a PDF and have Claude summarize it (Files API, Python SDK)**

These steps use the Claude Files API through `client.files` in the Anthropic Python SDK 0.124.0 or later, with no beta header.

**1. Upload the file.** The `file` argument of `client.files.upload` takes one of three forms: a `(filename, content, content_type)` tuple, a `pathlib.Path` or other `PathLike`, or an open binary file object. Given a path, the SDK reads the file on your behalf, and that read is async-safe when you use `AsyncAnthropic`.

```python
import anthropic
from pathlib import Path

client = anthropic.Anthropic()

uploaded = client.files.upload(
    file=("report.pdf", open("report.pdf", "rb"), "application/pdf"),
)
# or: client.files.upload(file=Path("report.pdf"))
print(f"File ID: {uploaded.id}")
print(f"Size: {uploaded.size_bytes} bytes")
```

The returned object carries the file's identifier in `id` and its size in `size_bytes`.

**2. Reference it in a message.** A PDF or text file goes into the user message as a `document` content block whose `source` has type `file`. Put the question in a `text` block beside it.

```python
response = client.messages.create(
    model="claude-opus-5-6",
    max_tokens=16000,
    messages=[{
        "role": "user",
        "content": [
            {"type": "text", "text": "Summarize the key findings in this report."},
            {
                "type": "document",
                "source": {"type": "file", "file_id": uploaded.id},
                "title": "Q4 Report",
                "citations": {"enabled": True}
            }
        ]
    }],
)
```

Both `title` and `citations` may be left out. The first names the document, and `{"enabled": True}` in the second turns citations on.

**3. Print the answer.** The response content is a list of blocks, so select the text ones:

```python
for block in response.content:
    if block.type == "text":
        print(block.text)
```